**We left the "from any IP address" box selected on our Claude IP allowlist. If someone hijacks an admin session and edits the list, could we find out afterward?**

Yes, on one condition: your organization must have set up the Compliance API. Its Activity Feed records changes to the IP allowlist (a beta feature), which lets you audit them.

The feed matters in your setup because of what the checkbox permits. **Allow admins to access this settings page from any IP address** in the Claude Console, or **Allow owners to access this settings page from any IP address** in claude.ai, lets a legitimate admin or owner repair the list from anywhere. An attacker with that person's session could do the same from a remote location, so review the recorded changes for edits nobody recognizes.